**Q: I ran the native installer for Claude Code and the terminal just sits there printing nothing. Is it frozen? And how will I know that it worked?**

Silence at that stage is expected. The native install command displays no progress while it downloads Claude Code, so let it finish. Once the installer is done, open a new terminal window and check the installation there:

```bash
claude --version
```

A working installation prints a version number followed by `(Claude Code)`. If the install or this check fails, the fix depends on the error message. For example, `command not found` or `not recognized` for `claude` points to your PATH, which you should verify.